Rosa maintains a small weather-lookup MCP server in her spare time. She has just listed it so that other people can find it, and she wants to know whether the listing is permanent enough to stop keeping her own copy of the metadata. She also hit an odd validation message and isn't sure where to complain.

The MCP Registry, which lists Model Context Protocol (MCP) servers, is currently in preview. Before general availability, breaking changes may happen and data may be reset. Rosa should therefore keep her `server.json` file, the JSON document describing her server, in her own repository, so she can publish again if a reset wipes her entry. For the strange message, the place to report problems is the project's GitHub issue tracker at https://github.com/modelcontextprotocol/registry/issues.